An engineer who hands over a CAD model for a parameter sweep has nothing to approve or roll back on the original afterward, because the original is never changed in place. Variants appear as new documents, or as clearly named configurations of that base, and Claude reports what it created and where those items are. This is how design-space-explore, the Autodesk Fusion variant skill in Anthropic's Claude for Manufacturing plugin, instructs Claude to work.